**Two APIs on one Jira Cloud site**

A Jira Cloud site serves two REST APIs under different paths, so a caller has to pick the right prefix. The official docs at `https://developer.atlassian.com/cloud/jira/platform/rest/v3/` go with the Platform API, found under `/rest/api/3/`. Those at `https://developer.atlassian.com/cloud/jira/software/rest/` go with the Agile API, found under `/rest/agile/1.0/`. Anthropic's Jira plugin in anthropics/claude-tag-plugins records both paths and both links in the endpoint reference of its `jira-api` skill.